**Rethrowing `RateLimitError` and `AuthenticationError` from a parse guard**

`RateLimitError` and `AuthenticationError` belong to the Claude SDK's typed API errors, and they say nothing about the quality of tool input. A guard written for unparseable JSON from an `eager_input_streaming` tool must rethrow them and the other typed API errors. It catches the parse error alone, which in Python is `ValueError`. The guard also needs a limit on how many times it retries. Otherwise a rate-limit or authentication failure gets misread as bad JSON.